Who handles isolation and network egress for a Claude Code cloud session depends on where the session runs. If your organization routes the session to its own infrastructure, your deployment is responsible for both; that arrangement is called a self-hosted environment. Without such routing, the shell commands and file edits Claude performs go to the default location, an isolated virtual machine that Anthropic manages.